**Q: Put `deniedModels` in my project's `.claude/settings.json`, got a warning, nothing's blocked. Why?**

That file is the wrong place for it. `deniedModels` has Managed scope, so Claude Code honors it only in the managed settings that your organization deploys. In user settings, project settings, local settings, or settings passed with the `--settings` flag, Claude Code ignores the key and shows a warning, which is what you saw. Check two other things when you move it: the value must be an array of model aliases or IDs, such as `["claude-opus-5-5"]`, and Claude Code must be v2.1.283 or later. When the key is unset, which is the default, it blocks no model.